**Design note: how Inference hooks authenticate to your server**

With Inference hooks, a Claude Enterprise organization's AI security server receives verdict requests and replies allow or deny before Claude processes the item. Two mechanisms let the server trust those requests, and neither lets you read the credential back from claude.ai.

*The signing secret.* Saving an endpoint for the first time generates a webhook signing secret. It is revealed once, and rotation is the only remedy if it's lost. The server checks the signature on every incoming request with it, including the one sent by **Test connection**.

*Custom request headers.* You can define as many as 16 static headers, which accompany every verdict request so the server can authenticate the caller. Their values are encrypted in storage and write-only: after saving, the form lists the names alone. Three habits follow from that design.

- Editing one header means typing every value again, because saving any header change requires all of them.
- Pointing the feature at a different endpoint URL wipes all stored values. This prevents credentials from being sent to a new destination, and you re-enter them after the change.
- Testing uses the URL and headers currently in the form and ignores the saved values, so fill in stored header values before clicking **Test connection**.

*Naming rules.* Header names use standard HTTP token characters, with `-` in place of `_`, and values are limited to printable ASCII. Reserved names are unavailable: request-framing headers such as `Content-*` and `Host`, proxy and cookie headers, client-address headers such as `X-Forwarded-*`, the `webhook-*` signature headers, and anything starting with `X-Anthropic-*`.